# Prompt review: tightening one-off recap requests for Claude Tag

A teammate drafted three Slack messages asking Claude Tag, which summarizes Slack threads and channels, for one-off recaps. Each draft lacks a boundary. A good recap prompt limits the work by a time window, a single thread, or a grouping, and that limit is what gives the summary a shape you can verify.

**Draft 1:** `@Claude catch me up.`

Nothing here says how far back to go. Naming the channel and a starting day supplies a time window:

```text
@Claude catch me up on this channel since Monday.
```

**Draft 2:** `@Claude what happened?`

The teammate cared about one discussion and how it ended. The revision confines Claude to that thread and asks for two lists, the settled points and the unsettled ones:

```text
@Claude what got decided in this thread, and what's still open?
```

**Draft 3:** `@Claude summarize what I missed.`

After a week away, the teammate wanted the conversation sorted by subject. The revision states the period and the grouping:

```text
@Claude summarize what I missed last week, grouped by topic.
```

With the revised wording, the reader knows what to compare each summary against: the messages since Monday in the first case, the single thread in the second, and last week's topics in the third.